**I invited the wrong email address to our Claude Enterprise org and they haven't accepted yet. I can't find a "cancel invite" button anywhere. What am I missing?**

The option is labeled differently than you expect. To revoke a pending invitation on a Claude Team or Enterprise plan, go to Organization settings > Members, click the "Pending" tab, find the person, and select "Remove from team." That is the same wording used for removing an existing member, but from the "Pending" tab it revokes the invite.

Cleaning these up is worth doing, because a pending invitation occupies one of your available seats immediately, before the person accepts. Admins and above can manage members on this page.